**Q: When does the corporate-legal plugin find out what kind of legal practice I work in, and where does it keep the answer?**

It asks near the start of setup. The `/cold-start-interview` skill of the corporate-legal plugin (the Corporate Counsel Plugin in Anthropic's anthropics/claude-for-legal GitHub repository) tells Claude to ask your practice setting once and early, during Part 0 of the interview. The timing matters because later questions depend on it: Part 1, which builds the company profile, and the escalation question in each practice-area module branch according to your answer. Claude records the setting on a `**Practice setting:**` line inside the `## Company profile` section of the plugin config, the file at `~/.claude/plugins/config/claude-for-legal/corporate-legal/CLAUDE.md`.